**The four pattern checks in Claude for Manufacturing's root-cause-capa skill**

Claude for Manufacturing is an Anthropic plugin in the anthropics/claude-plugins-official repository, published as a reference implementation that is not actively maintained. Its root-cause-capa skill (CAPA stands for corrective and preventive action) defines four pattern checks in the reference file `pattern-checks.md`: statistical process control (SPC) drift on the relevant characteristic, clustering of failures, correlation with a maintenance event, and recurrence.

One rule covers all four. Control limits, group comparisons and run rules are calculated in code, and the skill then has Claude state the computed result in plain language. The skill's reasoning is that a quality manager has a control chart of their own and will first test a claim such as "the process was drifting". An eyeballed claim with no arithmetic behind it quickly loses that person's trust.

SPC exists, in the skill's account, to catch a process that is fully in spec and clearly heading out. If every part passed but the last forty measurements sat above the centreline and trending, that is a different finding from one bad part, and no individual inspection would flag it.

Within the recurrence check, the strongest input is the value `recurrence_prior_capa_failed`. It means a fix was implemented and the problem returned, so the earlier root cause was wrong or the corrective action never really happened. Both possibilities should be stated, and the earlier 8D problem-solving report should be read before a new one is proposed.

A check can end in three states: it came back clean, it found something, or it could not run. The skill warns that collapsing these misleads. A clean result is evidence and goes in the appendix; failures not clustering by shift or operator, for example, is what makes clustering by material lot meaningful.